# Briefing: the late-alert test fixture in anthropics/oncall-kit

**What the kit is.** The On-Call Kit is Anthropic's reference implementation for running Claude in an incident channel. When an alert fires, Claude investigates and posts a first-pass diagnosis with a link behind every claim. A human decides what to do, and Claude then watches the fix land and records what was learned. A guided setup drafts the team's playbooks from its own incident history, such as alert threads. The repository is not maintained and accepts no contributions.

**What the fixture is.** Among the repository's test fixtures is `test-fixtures/corpus/threads/INC-2030.md`, a short incident thread dated 2026-05-17. The file labels itself "FICTIONAL — test fixture", which means its events were invented and should not be read as a report of a real incident.

**What happens in it.** An alert named `deploy-error-rate` fires at 16:52, long after the trouble started. One participant, Priya Shah, ties the error spike to release r-4412, shipped at 16:10, and points out that server errors in the 5xx range were already rising on the panel from 16:12. A second participant, Mel Ortiz, calls the threshold "way too slack." Priya Shah rolls the release back before dealing with the alert, and a message marked +36m confirms that the baseline is restored.

**What is left open.** The thread closes by flagging the alert for review, because it fired 40 minutes late. Priya Shah's view is that its evaluation window, the period over which the alert measures errors, was too long and should be 5m rather than 30m for this alert.